**I'm new to this. When the summary indexing evaluation in the Claude Cookbook's RAG notebook finishes, I assume it just gives me one accuracy score?**

You get five numbers. The Level 2 (Summary Indexing) evaluation in the Claude Cookbook's Python guide to retrieval augmented generation (RAG), published July 2, 2024, prints Average Precision, Average Recall, Average MRR (mean reciprocal rank), Average F1 and End-to-End Accuracy, each to four decimal places:

```python
print(f"Average Precision: {avg_precision:.4f}")
print(f"Average Recall: {avg_recall:.4f}")
print(f"Average MRR: {avg_mrr:.4f}")
print(f"Average F1: {f1:.4f}")
print(f"End-to-End Accuracy: {e2e_accuracy:.4f}")
```

The first four come from `evaluate_retrieval` and describe how well the search found the right document chunks. The last comes from `evaluate_end_to_end` and describes whether the generated answers were correct. The guide measures the retrieval pipeline and end-to-end performance independently.